Before reaching out to anyone, a company on Amazon Bedrock or Claude Models on Google Cloud (Google managed) should check whether it holds a Business Associate Agreement (BAA) with Anthropic, because with one, neither platform currently offers access. Without one, the contact depends on the cloud. Bedrock users go through AWS. Users of the Google managed offering go through their Anthropic account team, or through Anthropic's sales team if they lack one. These routes lead to Enterprise Frontier Safeguards (EFS), a beta program.